Migration from Claude Fable 5.1 to Claude Fable 5.2 has four breaking changes. The history-editing check, which covers edits to earlier conversation turns, is enforced for every account. No earlier-released model can read Claude Fable 5.2's thinking blocks. The `computer_20251124` computer use tool returns a 400 on every platform except Amazon Bedrock, and `computer_toolset_20260801` is the one to use. With the advisor tool, a Claude Fable 5.2 executor accepts only `claude-fable-5-2` or `claude-mythos-5-2` as its advisor.